**Q: I'm new to all this and just came across Financial Datasets in the Claude marketplace. What kinds of research could I actually do with it?**

The plugin is meant for researching companies and markets. Its marketplace listing names these kinds of data and functions:

- real-time and historical prices
- primary-source SEC filings, meaning the documents filed with the U.S. Securities and Exchange Commission
- financial statements and metrics
- earnings
- operating KPIs (key performance indicators)
- news
- insider and institutional ownership
- index fund holdings
- interest rates
- stock screening

The listing puts the coverage of Financial Datasets at 27,000+ active and delisted U.S. tickers, so that research extends to stocks that have left their exchange.